**Domain-specific MCP prompts**

MCP prompts, the instruction templates that a Model Context Protocol server supplies to clients, work best when they are specialized for that server's domain. A document management server might provide prompts for formatting, summarizing or analyzing documents. A data analysis server might instead provide prompts for generating reports or visualizations. In each case the prompts match the kind of work the server handles.